**Q: On the "customers apply directly" path for Enterprise Frontier Safeguards, can we host one shared bucket and review Safety Cases for everybody as a convenience?**

Neither fits that path. When Anthropic has told your platform that its customers apply directly for Enterprise Frontier Safeguards (EFS), each customer must hold their own bucket and key, and each customer reviews their own Safety Cases.

Your part in eligibility also shrinks. You don't receive Anthropic's eligibility list, and you don't mark customers as eligible. These rules hold only for platforms that Anthropic has told to work this way, and onboarding for them follows separate steps for customers who apply to Anthropic.